# Which keyboard behavior to expect from each kind of Claude artifact

An artifact opened from a Claude conversation appears in a panel with a header of buttons above the content. Three keys are common to every artifact that opens in the current artifact panel: Return (Enter on Windows) opens it from the conversation, Tab walks the header's buttons and then enters the artifact, and Shift+Tab returns from the artifact to the header. Beyond those, behavior depends on what you opened.

**A Claude Slides deck or a Claude Design design.** Use comment mode to leave feedback. You turn it on from "Comment" in the header and then choose the thing to comment on.

**A doc in Claude Docs.** Comment mode doesn't apply. The comment button in the header shows or hides the list of all comments, and adding a comment uses the doc's own comment shortcut.

**A web page that Claude wrote.** See whether it contains links or buttons. When it has none, Tab passes over it and the arrow keys don't scroll it, which is a known limitation.

**A legacy artifact.** These have controls at the top of the panel to view the code, copy the content, or download it. In other artifacts, Escape dismisses a menu or pop-up, steps outward to the panel, and closes the panel once focus is on the panel itself. A legacy artifact has no such Escape route out of its content.

Claude Docs, Claude Slides, and Claude Design are available on Free, Pro, Max, Ultra, Team, and Enterprise plans. Enterprise plans get them by default on October 15, 2026, and owners can switch them on earlier in Organization settings > Artifacts.